**Q: I inherited an Azure subscription that calls Claude through Microsoft Foundry, and nobody left notes. Who set what Anthropic keeps from those calls, and how do I find out?**

Anthropic set it. What Anthropic retains from Claude calls through Microsoft Foundry is configured by Anthropic, separately for each Azure subscription. To learn the settings for the one you inherited, contact either your Anthropic account team or your Microsoft seller.

Don't infer the answer from somewhere else in your company. The data retention settings of a Claude Console organization, including any kind of zero data retention, don't apply to Foundry calls, and zero data retention on a different Azure subscription doesn't carry over. If you took over several subscriptions, ask about each one.